Ranking and time bucketing are two ways the Usage and Cost Analytics API (beta) on Claude Platform arranges its results. Ranking orders results by tokens, requests or cost, which surfaces top consumers, such as the API keys that spend the most in a month. Time bucketing divides results into daily, hourly or per-minute periods, producing time series suited to dashboards and finance reports.